Employees at a manufacturing company keep sending contract questions to the employment lawyer and hiring questions to the contracts lawyer. The legal department's coordinator forwards messages all day. She wants a way to route people correctly, but her department has no developers.

Anthropic's Legal team tackled the routing problem itself. The July 24, 2025 article "How Anthropic teams use Claude Code", about employees' use of the agentic coding tool Claude Code, reports that the team created prototype "phone tree" systems to help team members connect with the right lawyer at Anthropic. A phone tree directs a person through a series of choices to the right contact.

Anthropic described these systems as prototypes and called the use case "particularly unique". It said the work demonstrated how departments can build custom tools without traditional development resources.